**What does it mean when a Claude Code tool result says my MCP server "is disabled"? Did the tool partly run?**

The tool didn't run at all. The full text is:

```text
MCP server "<name>" is disabled — re-enable it via /mcp to use its tools
```

Claude called a tool that belongs to an MCP server that is turned off. Claude Code didn't connect to the server, and Claude received this text in place of a result.

If you turned the server off on purpose, you don't need to do anything. If Claude needs the server's tools for the task, run `/mcp` at the Claude Code prompt and turn the server back on from there.